**I'm updating an OpenTelemetry destination through the Claude API and only want to touch one trace setting. If I leave the other trace fields out, they snap back to their defaults, right?**

No, they keep the values already stored. In the beta Telemetry Destinations endpoints, create and update requests set trace settings with `BetaTelemetryDestinationTracesParams`, and an omitted field behaves differently in the two cases. On create, it takes its default. On update, its stored value stays in place. So a request to the update endpoint can carry just the trace field you want to change:

```
POST /v1/organizations/telemetry_destinations/{destination_id}
```

Defaults fill in omitted trace fields only when the destination is first registered with `POST /v1/organizations/telemetry_destinations`.